**`events.data[0].type` as the loop's exit test (Python)**

`events.data[0].type` tells a Python SDK polling loop whether a self-hosted Claude Managed Agents server has finished copying a turn's outputs. Until the copy is done, the request returns the last tool result. The loop breaks once the type is the preview event `session.files_synced`, and gives up after 60 checks:

```python
client = Anthropic()
session_id = os.environ["SESSION_ID"]
betas = ["managed-agents-2026-04-01", "self-hosted-files-2026-12-09"]
event_types: list = ["user.tool_result", "session.files_synced"]

for _ in range(60):
    events = client.beta.sessions.events.list(
        session_id, types=event_types, order="desc", limit=1, betas=betas
    )
    if events.data and events.data[0].type == "session.files_synced":
        print("Files synced")
        break
    time.sleep(5)
```